Something puzzles the co-founder of a wedding-invitation design tool. A friend's Claude Console organization rejects member-removal requests made with an API key, yet her own old script removes members with a key and never fails. None of her admins remembers changing anything.

Both behaviors can be correct. Removing a member through the Admin API is a sensitive action, which no type of API key can perform by default. In some organizations, however, Anthropic turned on **Allow API keys to perform sensitive actions** so that existing scripts kept working. The setting can therefore be on without any admin having enabled it.

She can check its state on the Security page at platform.claude.com/settings/security. With it on, a leaked key can perform these actions too, so she can move the script to an access token with the `org:admin` scope and turn the setting off once nothing needs it.